After a year of resolved disputes, a retailer's litigation counsel would like her list of active cases shorter, but she hesitates to mark anything finished if that erases it. With the litigation-legal plugin from Anthropic's claude-for-legal repository, closing does not erase anything. Its matter-close skill does not delete matters. A closed matter keeps its row in `_log.yaml`, the matter log, and its folder stays on disk under `~/.claude/plugins/config/claude-for-legal/litigation-legal/matters/[slug]/`.

The skill's own explanation is that closed matters are "the training set for the portfolio's judgment." It treats each outcome as data that calibrates the risk framework for future matters. Her active list still gets shorter: the row is marked `status: closed`, and `/portfolio-status` filters closed matters out of active rollups.